**The parameter grid in the eval-audit-and-sweep skill**

The "Picking the Right Model" workshop at the Code with Claude conference (anthropics/cwc-workshops, `rightmodel` folder) includes a Claude Code skill named eval-audit-and-sweep. Its Phase 2 reference, `references/sweep.md`, is a framework-agnostic guide to one question: for a given task, which (model, parameters) cell gives the best quality per dollar and per second? A cell is one model paired with one combination of settings. The guide argues that the answer is almost never "the biggest model with everything turned on," and that the only way to know is to measure. Harness specifics live in companion files, such as `tau2-bench.md` for Sierra's tau2-bench.

Two reasoning knobs are crossed fully, because the guide treats them as independent. `output_config.effort` is a behavioural signal for how proactively the model explores, gathers context and invests in thoroughness, and it applies whether or not thinking is on. `thinking: {"type": "adaptive"}` toggles the extended-thinking block.

As of early 2026 the recommended grid used the latest release in each family:

| Model | Thinking | Effort | Cells |
|---|---|---|---|
| `claude-haiku-4-5` | off, or `{"type": "enabled", "budget_tokens": 4096}` | no parameter | 2 |
| `claude-sonnet-4-6` | off, adaptive | `low`, `medium`, `high` | 6 |
| `claude-opus-4-7` | off, adaptive | `low`, `medium`, `high` | 6 |

The total was 14 cells per trial, with 3 independent trials of the same task set averaged.

Haiku 4.5 was the exception for two reasons, according to the guide: it did not accept adaptive thinking and it had no effort parameter. For Sonnet 4.6 and Opus 4.7, effort was sent as top-level `output_config: {"effort": ...}`. A `max` level existed but was model-specific (Opus 4.6 only at that time), so the guide omitted it unless the user asked.